A developer at a property-management company has lookup functions that sometimes fail, for example when a lease number doesn't exist. Her Python agent loop on the Claude API sends the failure text back in the same form as a good result, and she wants failures labeled.

The `run_task()` loop in the Claude Cookbook's latency optimization guide does this with the `is_error` field on the `tool_result` block, the block that carries a tool's output back to the model. When the result text starts with `"ERROR: "`, the loop adds `"is_error": True`; otherwise it leaves the field off.

```python
blocks = [
    {"type": "tool_result", "tool_use_id": b.id, "content": r}
    | ({"is_error": True} if r.startswith("ERROR: ") else {})
    for b, r in zip(uses, results, strict=True)
]
```

`uses` holds the reply's `tool_use` blocks and `results` their output strings. Her functions need to return that prefix on failure for the check to match.